Three people on a payments team want different things from the agent that tends their GitHub pull requests. Omar wants it to leave the tests alone on today's change. Bea wants less help on everything she opens. Their lead wants one rule for the whole repository.

PR Steward, which works on pull requests in repositories where it's on, can be adjusted at each of those scopes:

- **One pull request that you opened**: Omar starts a comment on it with `@claude`.
- **Every pull request that you open**: Bea uses her settings on claude.ai to turn PR Steward off or limit it, choose what it works on, or enter instructions.
- **Everyone's pull requests in a repository**: the lead saves a file at `.claude/skills/steward/SKILL.md` there.

Omar's comment could be:

```text
@claude only fix the lint failures. I'm still working on the tests.
```